An EPUB book is one of two outputs available to someone who pastes Markdown into Claude and wants it in another format; the other is a Word document (.docx). Both can be made from the same text, and the plugin that offers them is Markdown to Word, listed in the Claude marketplace and made by Pagespool.